**Asking a subagent a follow-up question**

Suppose a coordinator agent in Claude Managed Agents (beta) sent a subagent to research one source, read the report, and now wants more detail on one point. It can message that same subagent again, and the earlier exchange is still there for the subagent to draw on. This works because each agent in a multiagent session runs in its own thread, a context-isolated event stream with its own history, and those threads persist between delegations.